Published artifacts, a list in Organization settings > Artifacts on Claude Team and Enterprise plans, lets an Owner or Primary Owner stop sharing an artifact whose creator has left. They find it by name and choose "Stop sharing with [organization name]" or "Delete" from its menu. Artifacts shared with the organization otherwise stay shared after the creator's departure. On Team plans they remain on Explore. On Enterprise plans they remain there only if someone turned on "Show on Explore," an owner added them, or they're featured. An owner or Admin can remove them. Legacy artifacts aren't in this list.